A language-tutoring app on the Claude API runs hour-long lessons with Claude Sonnet 5.6, drawing exercises from a remote tool server that another team redeploys often. The developer wants lessons in progress to survive those redeploys.

With the MCP connector (beta), which lets Claude call tools on a remote MCP server, Claude Sonnet 5.6 counts a change to the server's tools as a history edit, and the next request can return a 400. Pinning the tool list addresses this. The developer sends beta `mcp-client-2026-09-15` instead of `mcp-client-2025-11-20` on every request, which in Python is:

```python
betas=["mcp-client-2026-09-15"],
```

Each assistant message then goes back unchanged, including its `mcp_tool_listing` blocks. The app's display code needs a fix too: anything that reads `content[0]` must skip those blocks. The pinning beta is on the Claude API and Claude Models on Google Cloud (Anthropic managed).